**My Python Agent SDK weather tool is wrapped in `create_sdk_mcp_server`. Does it have to stay an MCP server in Claude Managed Agents?**

It doesn't. Suppose your Claude Agent SDK code decorates a function with `@tool("get_weather", "Get the current weather for a city.", {"city": str})` and exposes it in `mcp_servers` through `create_sdk_mcp_server("weather", "1.0", tools=[get_weather])`. In Claude Managed Agents (beta), that tool becomes a custom tool: one entry in the `tools` list passed to `client.beta.agents.create(...)`. The name and description carry over unchanged, and the `{"city": str}` shorthand is written out as JSON Schema under `input_schema`:

```python
{
    "type": "custom",
    "name": "get_weather",
    "description": "Get the current weather for a city.",
    "input_schema": {
        "type": "object",
        "properties": {"city": {"type": "string"}},
        "required": ["city"],
    },
}
```

The function itself stays in your process, and your client runs it when an `agent.custom_tool_use` event arrives.